Claude Opus 4.7, a legacy Anthropic model with the Claude API ID `claude-opus-4-7`, was released on April 16, 2026. Its retirement is set for no sooner than April 16, 2027, exactly one year after the release. The retirement entry is worded as an earliest possible date: the model will not be retired before that day, and the wording does not fix April 16, 2027 as the day it ends.